**Choosing between a loud failure and a dropped block**

When earlier history has changed under a preserved `thinking` block, a Claude API caller can have the edit raise an error or have the block dropped so the request succeeds. The values are `"error"` and `"drop_block"`. They belong to one key, `prefix_mismatch_behavior`, nested in `thinking.block_binding` and used with the beta `thinking-binding-controls-2026-08-01`. No other key name under `block_binding` is documented for this, so check the spelling. Other `thinking` fields are left out here:

```json
{"thinking": {"block_binding": {"prefix_mismatch_behavior": "drop_block"}}}
```